Seven Available models and one beta model make up the choices for reasoning after a tool result on Azure-hosted Foundry. Claude Haiku 4.5 is the beta one, and it requires the beta along with extended thinking, which is deprecated. The rest are Claude Haiku 5.5; Claude Sonnet 5, 5.5 and 5.6; and Claude Opus 4.8, 5 and 5.5. This is the Messages API list for interleaved thinking on Microsoft Foundry (hosted on Azure).